**Q: What's Claude Design? A parameter or tool I enable in Claude API requests?**

Neither. Claude Design is for frontend design work done outside the Claude API. It gives you a canvas and design tools, and Claude generates designs there and iterates on them with you interactively. The choice depends on where the work happens. If your application calls the API to produce front ends, for example with Claude Opus 4.5 or Claude Opus 4.6, steer the look with design guidance in the system prompt. If you want to develop a design interactively on a canvas, use Claude Design. A getting-started article is at https://support.claude.com/en/articles/14604416-get-started-with-claude-design.